Risk detection relies on an SMTP connection to reach the people who run a self-hosted Claude Managed Agents server. It sends email on two occasions. One is when its daily check finds new high-risk sessions, and the other is when it pauses an agent. The feature has to be part of your installed release: upgrade every server to a release that includes risk detection first, and connect the SMTP server after that.